**I like to comment my code heavily, line by line. I assume the Computer Use Demo maintainers would appreciate that in a pull request?**

The project's coding standards ask for the opposite. Contributors to the Computer Use Demo in Anthropic's anthropics/claude-quickstarts repository are told: "Avoid inline comments - code should be self-documenting". The same standards ask for clear, descriptive names for variables and functions, and for functions that stay focused on a single purpose. Python code should follow the PEP 8 style guidelines, and all Python functions should have type hints. Docstrings are handled separately: the documentation guidelines ask for them on all public classes and methods.